Two complaints land on the developer of a used-camera marketplace in the same week. The listing importer breaks when a reply from Claude Opus 5.6 arrives as friendly prose and not as fields, and the title-cleanup job uses more tokens than such a small task seems to deserve.

Each complaint maps to a separate Claude Platform feature for controlling how Claude responds. Structured outputs handles the shape: the developer supplies a JSON schema, a description of the expected fields such as brand, model and condition, and the feature makes the response follow it. Effort handles the spending: it controls how many tokens Claude spends on a response, trading thoroughness for token efficiency. The importer therefore needs structured outputs, and the title job needs an effort adjustment. The developer should expect that saving tokens through effort gives up some thoroughness.